To set a virtual background with the Zoom Apps SDK (`@zoom/appssdk`), an app passes base64 image data as `imageData` to `setVirtualBackground`, and it removes the background with `removeVirtualBackground()`. Mirroring the user's video means sending `{ mirrorMyVideo: true }` to `setVideoMirrorEffect`. For a listing of cameras, returned as `{ cameras }`, the call is `listCameras()`. All four methods fall under the SDK's Media APIs.

```javascript
await zoomSdk.setVirtualBackground({ imageData: 'base64-data' });
await zoomSdk.setVideoMirrorEffect({ mirrorMyVideo: true });
```